**Q: A colleague told me that Claude writes Anthropic's privacy impact assessments from start to finish with no lawyer involved. True? And how much time does it save?**

Your colleague is mistaken about the lawyer. In Anthropic's workflow, a lawyer can ask Claude to read the prior privacy impact assessments (PIAs), apply the standard concerns from a Skill that captures the company's format and the issues to look for, and draft a new PIA from that context. The lawyer then reviews and finalizes the document. Anthropic reports that, end to end, the workflow reduces the time spent on each PIA from roughly two hours to thirty minutes.